To keep particular custom tools' results from supplying URLs to web_fetch, a Claude Managed Agents agent defined with the Anthropic Terraform provider can carry an exclusion list of 1 to 128 entries, no two sharing a name. Excluding nothing cannot be written as an empty list, since that is rejected; "all" expresses it instead. The exclusion list is `web_fetch.url_sources.client_tool_results.except.tools` in the `anthropic_beta_agent` resource. This fragment shows the "all" form that leaves out no tool's results:

```terraform
client_tool_results = { all = {} }
```